**`client.organization.workspaces.rateLimits` (Anthropic TypeScript SDK)**

`client.organization.workspaces.rateLimits` covers a workspace's rate limits in the Anthropic TypeScript SDK with two methods. `list` takes the workspace ID and a params object, calls GET /v1/organizations/workspaces/{workspace_id}/rate_limits, and returns `WorkspaceRateLimitsPageCursor`. `update` changes one limit: its first argument is the rate limit ID, followed by a params object. It calls POST /v1/organizations/workspaces/{workspace_id}/rate_limits/{rate_limit_id} and returns `WorkspaceRateLimit`.

```
client.organization.workspaces.rateLimits.list(workspaceID, { ...params }) -> WorkspaceRateLimitsPageCursor
client.organization.workspaces.rateLimits.update(rateLimitID, { ...params }) -> WorkspaceRateLimit
```